**Where to save a colors mod so that it loads**

For your own colors to show up in the Claude Desktop Code tab (Claude Code v2.1.324 or newer), the mod needs a location that Claude Code loads at session start, and you then need to open a new local session. A directory inside `~/.claude/skills/` is such a location. In it, place the manifest at `.claude-plugin/plugin.json`, and put four files in `hooks/`: `hooks.json`, your `register.js` code, and the theme helper's `make-colors.js` and `make-colors.d.ts`. The example mod built this way is `paper`, kept in `~/.claude/skills/paper/`.